`quote-build` in the claude-for-manufacturing plugin can block one line item of an intake form while still quoting the others. The intake form contract gives two cases. When a line has no quantity, or its `material` is null, the skill blocks that line and lists what is blocked and why. When a line's `line_bid_decision` is `declined`, the skill blocks that line and lists it as not quoted, by the estimator's decision.